Default palette and typography in Claude Opus 4.8 follow a consistent house style, a product of the model's strong design instincts:

- **Background:** warm cream or off-white, roughly `#F4F1EA`
- **Accent color:** terracotta or amber
- **Display type:** serif faces, namely Georgia, Fraunces or Playfair
- **Word accents:** italic

The hex value is approximate, so a generated page can land near it without matching it exactly.